**Stored transcripts and what they mean for zero data retention**

A transcript from an agent session that worked on a GitHub repository stays stored until you delete it, since Claude Managed Agents treats each session as a stateful resource. Zero data retention, abbreviated ZDR, does not cover the beta GitHub access feature. Only one case is carved out: self-hosted Managed Agents running under Legacy ZDR.